A team that wants to keep its sliding window on the Claude API has to deal with the retained turns' `thinking` blocks, which stop verifying once earlier turns are gone. If the window can be replaced, server-side compaction, context editing, or simple compaction (a summary and the new turn only) are the alternatives. If it stays, strip that thinking deterministically, record the strip, and measure the impact. Letting the API drop those blocks has an equivalent effect, also to be measured, and is requested by sending `drop_block`.